The standard Claude API error shape is what the Claude Tag API (beta, Claude Enterprise organizations only) uses for failed requests. Some statuses have several possible causes, and for those the body can include `error.details.error_code`, a value to look up in the Claude Tag API's list of error codes. The field isn't always present; without it, the HTTP status determines the fix. If you call the API through an SDK or the `ant` CLI, install the latest version before you start debugging.